**When I update a user profile in the Claude API beta, I have to resend every field or the missing ones get wiped, correct?**

That's mistaken. A user profile is the record that registers one of your end customers, and Update User Profile, a POST to `/v1/user_profiles/{user_profile_id}`, changes its details while leaving any field you don't send as it is. You only need to include what you want to change.

Two other methods work on the same path. GET is Get User Profile, which fetches the profile by ID so you can check the details stored for it. DELETE is Delete User Profile, which you might call when the end customer closes their account, for example.